A logistics engineer has sketched a system in which one large model splits each shipment problem into pieces and hands them to several small models. The coordination code is growing, and she wonders whether the arrangement could run the other way around.

Her sketch is the common sub-agent pattern: a larger orchestrator model decomposes the work and delegates it to smaller worker models. Anthropic's advisor strategy, described on April 9, 2026, inverts it. A smaller, more cost-effective model, Sonnet or Haiku, drives the task as the executor and escalates to Opus, the advisor, for guidance. The design has no decomposition, no worker pool and no orchestration logic.

The inversion also changes where the money goes. Anthropic says frontier-level reasoning applies only when the executor needs it, and the rest of the run stays at executor-level cost.